When a business owner asks for more posts, three things should be reported before any new dates are proposed: the posts published since the previous run, the posts still scheduled, and the date where the gap starts. Claude gets them by opening the existing calendar first. It then offers to extend from the gap and confirms the posting cadence, asking something like "Same cadence, three a week?" This extend-rather-than-rebuild rule belongs to the social-content-engine skill in Anthropic's small-business plugin.